Keeping a code-review agent's web tools off takes two small objects in its definition, sent to `POST /v1/agents` in the Claude Managed Agents beta (`managed-agents-2026-04-01`). The reviewer still has the built-in toolset and its own custom linter tool, both listed in a single `tools` array. Set `enabled` to true only for a job that, as described, needs the web; general-purpose or open-ended jobs stay off. The two objects form the `configs` array of the `agent_toolset_20260401` entry:

```json
"configs": [
  { "name": "web_fetch", "enabled": false },
  { "name": "web_search", "enabled": false }
]
```